**Q: To stop Claude spans from a health-check routine, do I need to rip out my global OpenTelemetry provider? The rest of the app should stay traced.**

No, the provider can stay registered. The Anthropic Python SDK lets you turn spans off at the client level, so give the health check its own client built with `open_telemetry=False`:

```python
from anthropic import Anthropic

quiet_client = Anthropic(open_telemetry=False)

quiet_client.messages.create(
    model="claude-opus-5-6",
    max_tokens=1024,
    messages=[{"role": "user", "content": "Hello, Claude"}],
)
```

A span is the record OpenTelemetry keeps for a traced operation, and `quiet_client` produces none of them. The setting applies to that one client only, so the `Anthropic()` client used by the rest of your application is not covered by it.